`pnpm` is the package manager used by anthropics/anthropic-sdk-typescript, the GitHub repository of the Anthropic SDK for TypeScript (`@anthropic-ai/sdk` on npm). The repository's CONTRIBUTING.md allows that other package managers may work, but it says they are not officially supported for development. The setup command it gives for dependencies is a pnpm command:

```sh
$ pnpm install
```